**Questions and Answers: Location and Emergency Scopes in the Zoom Phone Dashboard**

The answers below come from the granular OAuth scopes reference in the partner-built Zoom plugin, which lives in the anthropics/knowledge-work-plugins repository. Granular scopes are the colon-separated strings that the reference lists for each Zoom API endpoint. All of the scope names here appear there with an `:admin` suffix and with a `:master` suffix.

**Do users and IP phones share a real-time location scope?**
They do not. "List real time location for users" is listed with `phone:read:realtime_location_users`, whereas "List real time location for IP phones" is listed with `phone:read:realtime_location_devices`. The second name says `devices` even though the endpoint title says IP phones.

**Which scope goes with tracked locations?**
"List tracked locations" uses `phone:read:list_tracked_locations`, so the full strings are `phone:read:list_tracked_locations:admin` and `phone:read:list_tracked_locations:master`.

**What covers personal location and sharing permission?**
Two separate scopes do. The reference pairs "List detectable personal location users" with `phone:read:detectable_personal_location`, and it pairs "List users permission for location sharing" with `phone:read:location_sharing_permission`.

**Are there Dashboard scopes related to emergency services?**
There are two. Default emergency address users are listed through `phone:read:default_emergency_address`, and nomadic emergency services users through `phone:read:nomadic_emergency_services`.

**What would the full set look like in the `:master` variant?**

```
phone:read:realtime_location_users:master
phone:read:realtime_location_devices:master
phone:read:list_tracked_locations:master
phone:read:detectable_personal_location:master
phone:read:location_sharing_permission:master
phone:read:default_emergency_address:master
phone:read:nomadic_emergency_services:master
```

Each of these seven Dashboard endpoints has its own scope name in the reference.